**Memo to teams publishing an MCP server through our Claude Enterprise MCP tunnel**

Your server is about to receive a route, the entry that tells the tunnel's proxy which internal host and port to forward requests to. Four properties of MCP tunnels put access control in your hands.

**Sign-in is your job.** The tunnel presents no authentication to the servers behind it. Require OAuth on your server, following the [MCP authorization specification](https://modelcontextprotocol.io/specification/2025-11-25/basic/authorization), and find out whether OAuth sign-in must also be set up through the tunnel.

**An encrypted request isn't necessarily Anthropic's.** Anthropic limits who can use the tunnel, and that shuts out callers on the internet. A system positioned between Anthropic and our proxy can nevertheless slip in requests of its own. The tunnel's TLS session, the encryption from Anthropic to the proxy, doesn't establish who sent a request, so your server must verify each caller.

**A route serves the whole organization.** Claude can call it for any member. If only the support team should use your ticketing tools, enforce that rule on your server.

**A route opens the entire port.** Every path on the routed host and port becomes reachable, not only the MCP endpoint, so require authentication on all of them. When an endpoint has to work without authentication, its kind decides where it goes:

- OAuth metadata, token, and registration endpoints may remain open on the routed port.
- Everything else, including health checks, metrics, and an MCP server that has no sign-in, belongs on a port with no route.

Before you request a route, list the paths that your port serves and sort each one by these rules.